Before a design review, the lead engineer of a cookbook publisher's food-history tool asks exactly which configurations lie behind Anthropic's research numbers. The answer is the November 3, 2026 measurement on DeepResearch Bench II, a benchmark for research agents. It covered eight settings, each a model paired with an effort level:

- Claude Sonnet 5.5 at `high`
- Claude Opus 5.5 at `medium`
- Claude Fable 5.1 at `low`, `medium`, and `high`
- Claude Fable 5.2, run before its release, at `low`, `medium`, and `high`

All of them ran on the Messages API with adaptive thinking, three runs per setting and one attempt per task. The three released models had the production safety classifiers on. The team's planned setup, Sonnet 5.5 at `medium`, is not on that list, so they measure it on their own tasks.